"Introduction to Model Context Protocol" is a course on Claude Academy that covers MCP, the Model Context Protocol. Its outline is organized into four parts. It opens with "Introduction", continues with "Hands-on with MCP servers", moves on to "Connecting with MCP clients", and closes with "Assessment and wrap up". The two middle parts split the subject between the server side and the client side of MCP.